Medallion's work in provider credentialing, licensing, and payer enrollment depends heavily on rules that Anthropic's September 14, 2026 article on Claude Tag calls arcane and undocumented. One example is which payers require a minimum number of credentialed providers before a group can enroll. State-specific regulations are another, and the article counts dozens of similar questions. Engineers at Medallion need these questions answered before they can codify a process into the product.